**Q: My Windows Zoom app joins meetings it doesn't host. How do I find out whether it's allowed to record, and ask for permission if it isn't?**

The screen share capture example in the partner-built Zoom plugin for Claude (anthropics/knowledge-work-plugins) handles both steps in one helper for the Zoom Meeting SDK. It calls `CanStartRecording(false, 0)` on the `IMeetingRecordingController`, stored as `g_recordController`. When the result is anything other than `SDKERR_SUCCESS`, it calls `RequestLocalRecordingPrivilege()` and returns false; otherwise it returns true. Recording permission is required for raw data access.

```cpp
bool checkPermission() {
    SDKError err = g_recordController->CanStartRecording(false, 0);
    if (err != SDKERR_SUCCESS) {
        std::cout << "Requesting recording permission..." << std::endl;
        g_recordController->RequestLocalRecordingPrivilege();
        return false;
    }
    return true;
}
```